Move-by-move commentary for an online chess club comes from Claude Haiku 4.5. While reading Anthropic's prompting best practices guide, the developer spots a promising technique, but its description names a different Claude model. He is tempted to paste it straight into production.

The model name is a condition. A technique that names a model should be treated as measured on that model. Before applying it to another one, test it against your own evaluations, meaning the test cases by which you judge output quality. Here that could be a saved set of games, run with and without the change.

Techniques in the guide that name no model carry wider scope. They apply to current Claude models, a group that includes Claude 4.6 and later models and Claude Haiku 4.5.